`usage` on the final message is where token usage for a streamed response is read in the Claude API Rust SDK. The message comes from an accumulating stream, one opened with `accumulate()` before `.await`. Awaiting `stream.final_message()` yields it, and `message.usage.output_tokens` then gives the number of output tokens, which can be printed on a new line after the streamed text.

```rust
let message = stream.final_message().await?;
println!("\n{} output tokens", message.usage.output_tokens);
```